An operations engineer at a staffing agency is deploying a colleague's meeting-transcript service. He needs to know which port it listens on, and he wants Zoom's notifications to arrive at a named route instead of the root. The service uses the SDK for Zoom Realtime Media Streams (RTMS), whose webhook server receives those notifications. According to the `zoom-rtms` skill in the partner-built Zoom plugin, two optional environment variables configure that server. `ZM_RTMS_PORT` sets the port and defaults to 8080. `ZM_RTMS_PATH` sets the path and defaults to `/`.

```bash
# Optional - Webhook server
ZM_RTMS_PORT=8080                      # Default: 8080
ZM_RTMS_PATH=/webhook                  # Default: /
```

With neither variable set, the server uses port 8080 and the root path. The value `/webhook` is an example rather than the default, so the engineer has to set `ZM_RTMS_PATH` himself to get that route.